Is the UET tag installed, and is it recording? Checking Microsoft Advertising conversion tracking involves that question, as well as a review of every conversion goal for type, tracking status, count type, window and revenue setting. Users of the Claude marketplace plugin Microsoft Ads Skills by PaidSync.ai can run these checks with the skill called `microsoft-uet-conversion-check`.